A founder of a small scheduling-software company has three rivals and a vague sense that they all sound alike. She wants one organized document that shows how each of them presents itself and where there is room for her company.

The `competitive-brief` skill does this job. It belongs to the Marketing plugin in Anthropic's `knowledge-work-plugins` GitHub repository. The skill researches competitors and generates a structured comparison of their positioning, messaging, content strategy and market presence, and it adds content gaps, opportunities and threats. The plugin is designed primarily for Cowork, Anthropic's agentic desktop application, and also works in Claude Code. She can install it with:

```bash
claude plugin marketplace add anthropics/knowledge-work-plugins
claude plugin install marketing@knowledge-work-plugins
```

After that, she names her three rivals and asks for the analysis.